A systems administrator has spent years setting up mail apps and calendar clients for colleagues, and she knows IMAP, CalDAV and CardDAV well. Now a coworker wants an AI assistant connected to Fastmail, and she asks where the new piece fits among the interfaces she already understands. Fastmail's own comparison, in its Claude marketplace listing, is that its MCP server should be thought of as another API sitting alongside IMAP, CalDAV and CardDAV. The difference Fastmail draws is the intended user. The MCP server is not designed for mail apps or calendar clients but for AI models to use directly. MCP itself is the open standard for how AI clients such as Claude talk to external data and tools.